Expecting a request-and-reply call, the author of a chess club's tournament recap tool stored whatever came back from posting a message and dug through it for the agent's write-up.

The Claude Managed Agents streaming pattern in the Go SDK looks elsewhere for the answer. `client.Beta.Sessions.Events.Send` returns a result and an error. The pattern drops the result with `_`, tests the error inline, and reads the reply from the session's event stream, which is opened before sending.

```go
stream := client.Beta.Sessions.Events.StreamEvents(ctx, session.ID, anthropic.BetaSessionEventStreamParams{})
defer stream.Close()

// params: an anthropic.BetaSessionEventSendParams holding the user message
if _, err := client.Beta.Sessions.Events.Send(ctx, session.ID, params); err != nil {
    panic(err)
}

for stream.Next() {
    switch event := stream.Current().AsAny().(type) {
    case anthropic.BetaManagedAgentsAgentMessageEvent:
        for _, block := range event.Content {
            fmt.Print(block.Text)
        }
    }
}
```

A complete loop also exits on a terminated event, or on an idle event whose `StopReason.Type` is not `"requires_action"`, and checks `stream.Err()` afterward.